A developer at an online plant nursery wants shoppers who type "something for a dark corner" to find shade-loving ferns. She has a Claude API account and goes looking for a way to turn product text into vectors. Anthropic does not offer its own embedding model, and one provider it points to is Voyage AI by MongoDB. Embeddings are numerical representations of text that let an app measure semantic similarity.

Access to Voyage AI models starts with a model API key, which is created in MongoDB Atlas:

1. Sign up for an Atlas account, or log in.
2. Inside the Atlas project, select **AI Model APIs** in the navigation bar.
3. Click **Create model API key**, give the key a name, and click **Create**.

For convenience, she then stores the key in an environment variable:

```bash
export VOYAGE_API_KEY="<your model API key>"
```